**Retiring a home-made text stitcher**

Aisha streams Claude Managed Agents sessions into a desktop app written in C#. To preview an agent's message while it is being produced, she wrote her own buffer that joins the incoming fragments, and she would prefer not to maintain it.

Version 12.36.0 (2026-07-16) of the Anthropic C# SDK added a helper for this job: a session delta accumulator for `agent.message` previews. Deltas are the incremental pieces of a streamed event, and the helper accumulates them. Aisha upgrades to 12.36.0 or later and replaces her buffer with it.

The same release added support for MCP Tunnels, where MCP is the Model Context Protocol. A later release, 12.52.0 (2026-09-30), still described MCP tunnels as a beta.